**A redirect left in place for migration to `/draft`**

To help users migrate to the `/draft` command, the Claude for Law School Clinics plugin (the legal-clinic folder of Anthropic's anthropics/claude-for-legal repository) retains one old skill purely as a pointer. Its frontmatter, meaning the metadata that opens its `SKILL.md`, marks it as not user-invocable and gives its name:

```yaml
name: form-generation
user-invocable: false
```

This redirect is the deprecated `form-generation` skill, whose function was absorbed by the draft skill.